Kwame's first intake sheet from Claude had usable values, yet two chores remained. His reviewer asked where in each contract a term came from, and he spent time reordering columns and fixing dropdown entries to match the team's format.

Two small changes improve a contract to ledger draft in Claude Cowork, the workflow that extracts ASC 606 fields from executed contracts. The first is a line added to the prompt:

```
cite the section number for each extracted field
```

With the clause reference requested, the audit trail is one click from the value. The second is a filled example sheet dropped into the working folder that holds the contracts, template and policy memo. Claude then matches the example's column order, naming and dropdown values exactly. Kwame applies both before rerunning the extraction.